**Terraform just replaced my Anthropic organization webhook. The signing secret I saved earlier should still work, shouldn't it?**

It won't carry over. When Terraform replaces an `anthropic_beta_organization_webhook` resource from the Anthropic Terraform provider, it creates a new endpoint, and the new endpoint has a new signing secret. Since the secret is not a Terraform attribute, you have to fetch it again after every replacement by regenerating it with the new resource's `id`:

```
POST /v1/organizations/webhooks/{webhook_endpoint_id}/regenerate_signing_secret
```

Save the returned value in place of the old one so that your receiver can verify deliveries to the new endpoint.